Can the public internet reach your Kubernetes issuer's key endpoint over HTTPS on port 443? If so, Anthropic has what it needs to validate pod token signatures for Claude API Workload Identity Federation (WIF). If not, signature validation is still possible, provided you can retrieve the key set, the JWKS, from within the cluster and register it yourself. That second arrangement is called `inline` mode.